**A session fails with an error that names a model**

When a message in a self-hosted Claude Code session fails and the error names a model, check whether your Amazon Bedrock or Google Cloud Agent Platform account serves that model. The missing one may be a model nobody selected, since Claude Code also has a background model and auto mode relies on a classifier model. Enable those two along with every model developers can pick, and on Bedrock add each to the policy as allowed. Self-hosted environments are available in public beta to Team and Enterprise plans.